*Which artifact holds which client class? Anthropic Java SDK, sync and async.*

Two artifacts divide them up:

- `anthropic-java-core` exposes `AnthropicClient`, `AnthropicClientAsync` and their implementation classes. None of these is bound to a particular HTTP library; they can all work with any HTTP client.
- `anthropic-java-client-okhttp` exposes `AnthropicOkHttpClient` and `AnthropicOkHttpClientAsync`, and it depends on OkHttp.

A typical setup line touches both artifacts:

```java
import com.anthropic.client.AnthropicClient;
import com.anthropic.client.okhttp.AnthropicOkHttpClient;

AnthropicClient client = AnthropicOkHttpClient.builder()
    .fromEnv()
    .build();
```

The variable's type comes from the core artifact, and the builder comes from the OkHttp artifact. It compiles with only `anthropic-java` declared because that artifact depends on the other two and exposes their APIs.